An engineering director approving a large port asks whether every agent doing the work has to run on a big model.

Not according to Anthropic's July 16, 2026 article on code migrations with Claude Code. From step 3, where everything is translated, through the remaining steps of the six-step process, the same multi-agent loop architecture runs: implement, review, and fix. Implementer agents produce the translations and reviewer agents evaluate that work. The implementer work can be offloaded to smaller models while the reviewers stay on larger ones.

The article's example is Mike Krieger, co-lead of Anthropic Labs, who migrated a Python codebase to TypeScript. He used Claude Sonnet when he fanned out 12 subagents for the main migration.